The "Webhooks 5-Minute Preflight Runbook" is a file at `skills/webhooks/RUNBOOK.md` in the Zoom plugin, a Claude plugin in the `partner-built` folder of Anthropic's knowledge-work-plugins GitHub repository. It is meant to be used before deep debugging, and it catches common Zoom webhook failures quickly. The runbook describes itself as an operational convention that is recommended. It is not a required skill file, because the standard entrypoint for an agent skill is `SKILL.md`.